A translation agency's internal tool records token counts per job from Claude's streamed replies. Its developer looks for one event holding input tokens, output tokens and the reason the reply ended, and can't find it.

The Claude Messages API spreads these across the stream. In a sample `claude-opus-5-6` response, `message_start` carries a message with empty `content`, a null `stop_reason` and initial usage of `{"input_tokens": 25, "output_tokens": 1}`. The ending comes later:

```sse
event: message_delta
data: {"type": "message_delta", "delta": {"stop_reason": "end_turn", "stop_sequence":null}, "usage": {"output_tokens": 15}}
```

For this sample, the tool takes 25 input tokens from `message_start`, and the stop reason `"end_turn"` with 15 output tokens from `message_delta`. A stream can contain more than one `message_delta`, and the token counts in its `usage` are cumulative, so the tool keeps the latest figure and doesn't add them up.